# Code review: MCP status checks and permissions in a Python agent

This change uses the Python Claude Agent SDK to connect to the Claude Code documentation server over MCP (Model Context Protocol).

```python
options = ClaudeAgentOptions(
    mcp_servers={
        "claude-code-docs": {
            "type": "http",
            "url": "https://code.claude.com/docs/mcp",
        }
    },
)

async for message in query(prompt="Explain hooks", options=options):
    if isinstance(message, SystemMessage) and message.subtype == "init":
        for server in message.data.get("mcp_servers", []):
            if server.get("status") != "connected":
                print(f"Server {server['name']} failed to connect")
```

**Comment 1: the lookup is correct.** Connection statuses arrive in the `system` message with subtype `init`, and `message.data.get("mcp_servers", [])` is the way to reach them in Python. TypeScript code would read `message.mcp_servers`.

**Comment 2: the comparison is too broad.** Testing `!= "connected"` reports a `"pending"` server as broken, and `"pending"` at init does not mean failure. Test for the failed state directly:

```python
if server.get("status") == "failed":
    print(f"Server {server['name']} failed to connect")
```

When a fresher status is needed later in the session, `ClaudeSDKClient.get_mcp_status()` provides it. The TypeScript counterpart is the query's `mcpServerStatus()` method.

**Comment 3: no permission is granted.** When Claude sees a server's tools and doesn't use them, the permission setting is the thing to check, and this change has none. Add a wildcard that auto-approves calls to this server's tools:

```python
allowed_tools=["mcp__claude-code-docs__*"],
```

The pattern is `mcp__servername__*`, and TypeScript spells the option `allowedTools`. Keep the two permission lists distinct: `allowedTools` pre-approves MCP tools, while `disallowedTools` denies them.